When a session could reasonably belong to several kinds of work, the taxonomy's definitions determined the results, and no human reviewer assigned the labels. An automated system did the labeling, and Anthropic warned that errors are possible with any classifier. These caveats apply to the category shares published in "How people are using Claude Cowork," Anthropic's analysis of 1.2 million Claude Cowork sessions from May 11–31, 2026.